**Will Migma emails display properly in old versions of Outlook?**

Migma says they will. In its listing on the Claude marketplace, the email marketing plugin states that its email engine renders across both modern and legacy inboxes, and it gives the range as "from Gmail to Outlook 2003." So the range it names reaches back as far as Outlook 2003. The same listing says the engine draws on insights from 100,000+ emails. Both the rendering range and the count of more than 100,000 emails are Migma's own statements about its engine.